**Fetching an MCP server's resource for display**

When the init message lists `mcp_read_resource_v1` among its `capabilities`, an application on TypeScript Agent SDK v0.3.280 or later can obtain an MCP server's `resources/read` result. It arrives as a `contents` array whose entries each have a `uri` and may have `mimeType`, `text`, `blob` and `_meta`. What comes back is HTML from a third party and is untrusted, so it belongs inside a sandbox when rendered. The method is `readMcpResource()`, and its result type is `SDKControlMcpReadResourceResponse`.